**Q: I'm connecting @claude to Asana. Does Anthropic's plugin come with any documentation of the Asana API itself, and how much does it cover?**

It does. The asana plugin in Anthropic's GitHub repository anthropics/claude-tag-plugins has a skill called asana-api, and that skill includes an endpoint reference for the Asana REST API at `references/api.md`. The reference covers users and workspaces, projects and sections, tasks, task search, stories (Asana's term for comments and activity), subtasks and dependencies, tags, attachments, custom fields, teams and portfolios, webhooks, the Batch API and audit log events. Its table of contents ends with a set of cross-cutting notes. For Asana's official documentation, it points to `https://developers.asana.com/reference/rest-api-reference`.